**Billing with a customer's token beyond the first hour**

Within 1 hour, the access token that your app received when a customer linked through Linked billing (beta) will have expired. That token was limited to billing the one customer whose connection supplied it. If your back end needs to keep obtaining such tokens for Claude API requests without going back to the customer for approval, the credential that makes this possible is a refresh token.